**What the ralph-loop setup script writes**

The ralph-loop plugin's setup script, `scripts/setup-ralph-loop.sh`, produces `.claude/ralph-loop.local.md` using a bash heredoc redirected through `cat`. The file opens with YAML frontmatter holding four fields: `iteration`, set to 1; `max_iterations`; `completion_promise`, wrapped in double quotes; and `started_at`, filled in by `date -Iseconds`. After the closing `---` line, the prompt follows as the markdown body. The plugin-dev plugin-settings reference shows it this way:

```bash
cat > ".claude/ralph-loop.local.md" <<EOF
---
iteration: 1
max_iterations: $MAX_ITERATIONS
completion_promise: "$COMPLETION_PROMISE"
started_at: "$(date -Iseconds)"
---

$PROMPT
EOF
```